**`session.status_idle` may not arrive with async tools**

`session.status_idle` is the event a Claude Managed Agents (beta) session emits when a tool call is still waiting and nothing else is left to do. In a session with async tools, that event might never come. Answer a call that needs confirmation when its tool-use event arrives, and pass that event's ID as `tool_use_id` in your `user.tool_confirmation`.